# Design note: exploration and ownership in the MCP Financial Services Interest Group

The Model Context Protocol (MCP) community separates the exploration of finance-related problems from the ownership of protocol changes. The Financial Services Interest Group (FSIG) explores, and Working Groups (WGs) hold delegated technical decision-making and delivery.

## What FSIG may do

Discussing potential solutions and recommending them is within its remit. So is prototyping, where useful and in collaboration with relevant WGs, and that extends to exploratory finance-specific extensions. A prototype serves to test whether an approach is feasible and to make requirements clearer.

## Where its authority stops

Standards-track deliverables do not default to FSIG. For SEPs, the proposals behind standards-track protocol changes, FSIG acts as a contributor alongside the relevant WGs. Its input takes four forms: problem statements, use cases, implementation experience and draft proposals. Sponsoring an SEP independently is out of scope, as is substituting for a WG's decision-making and delivery role. An experimental extension from FSIG can inform WG work without being a standards-track deliverable that FSIG owns.

## When no Working Group covers the gap

A missing WG does not shift ownership to FSIG. The group instead helps bring a WG into being, provided that the problem is widely acknowledged and broadly relevant and that a clear potential deliverable exists. Incubation consists of gathering three things:

1. Interest across Interest Groups and the wider community.
2. Potential contributors.
3. A clear problem statement.

These support a WG proposal made through MCP group governance, under the group formation rules.